Flowcharts, architecture diagrams, wireframes and mind maps can each be obtained by asking Claude for one, according to a plugin listing on the Claude marketplace. The claim there is that the user makes the request and the drawing then appears. The plugin that makes this claim is tldraw, which is meant for drawing and diagramming with Claude during work.